To inspect response headers without giving up the parsed message, an Anthropic TypeScript SDK user can get the two together. The result has a `data` field and a `response` field, the latter being the raw `Response` from `fetch()`. Parsing of the body finishes first, with two exceptions: requests using `stream: true` and file downloads leave `data` as an unread stream or `Response`. Chain `.withResponse()` onto the method's promise (an `APIPromise`) to get this:

```typescript
const { data: message, response: raw } = await client.messages
  .create({
    max_tokens: 1024,
    messages: [{ role: "user", content: "Hello, Claude" }],
    model: "claude-opus-5-6"
  })
  .withResponse();
```